# Comparing Chat Privileges in the Zoom Video SDK for Web

A chat privilege is the setting that determines what a participant may send. The host of a session can disable chat or limit it to public messages, so an app should check the privilege. The table shows how the React `Chat` example in the partner-built Zoom plugin (anthropics/knowledge-work-plugins) responds to each `ChatPrivilege` value.

| Privilege | Meaning | Text input | Send button | Receiver dropdown | Notice |
|---|---|---|---|---|---|
| `ChatPrivilege.All` | Chat to everyone and privately | Enabled | Disabled only while the trimmed input is empty | Enabled | None |
| `ChatPrivilege.EveryonePublicly` | Send to everyone only | Enabled | Disabled only while the trimmed input is empty | Disabled | None |
| `ChatPrivilege.NoOne` | No sending | Disabled | Disabled | Disabled | "Chat has been disabled by the host" |

The component's send function repeats the `NoOne` test in code, alongside a test for blank input:

```typescript
const sendMessage = async () => {
  if (!inputValue.trim()) return;
  if (privilege === ChatPrivilege.NoOne) return;

  try {
    if (selectedReceiver) {
      await chatClient.send(inputValue, selectedReceiver);
    } else {
      await chatClient.sendToAll(inputValue);
    }
    setInputValue('');
  } catch (error) {
    console.error('Send failed:', error);
  }
};
```

Past those two early returns, a selected receiver leads to `send` and no selection leads to `sendToAll`. The input is emptied only after a successful call.

A failed chat call such as `chatClient.sendToAll()` can be classified by `error.type`. The value tied to privileges is `INSUFFICIENT_PRIVILEGES`, which indicates that chat is disabled or that the user has no permission. Two other values cover different causes: `IMPROPER_MEETING_STATE` stands for not being in a session, and `INVALID_PARAMETERS` points to an invalid message or receiver.